"The rating drop is not about the work." A report can reach that conclusion when it sets praise beside complaints. For the sample business Okonkwo Mechanical, 9 signals praised the techs, while 11 concerned parts waits with no updates and 6 concerned double-bookings, so the low reviews traced to waiting and scheduling. Customers' exact words support every theme, labeled with where and when they were written and, for reviews, the stars given. The review-reputation skill in Anthropic's small-business plugin demonstrates this format in its example report.